Hannah's team runs a Model Context Protocol (MCP) server that offers ready-made instructions for tidying up documents. She wants those instructions applied to one file, plan.md, and wonders how her Python client tells the server which file she means.

The instructions are an MCP prompt, a reusable set of messages with variables. If the server has a `format_document` prompt that expects a `doc_id` parameter, the client sends an arguments dictionary whose key is the parameter name and whose value is the document:

```python
result = await self.session().get_prompt("format_document", {"doc_id": "plan.md"})
```

The value `plan.md` is interpolated into the prompt template, and `result.messages` holds the finished messages. To format another document, Hannah changes the value in the dictionary and keeps the same prompt.